A route in a Claude Enterprise MCP tunnel pairs a name with a server's internal URL, and the tunnel stack requires at least one. The name is made of lowercase letters, digits, and hyphens. The URL takes the form `scheme://host:port` and carries no path. If the scheme is `https://`, the proxy settings must also have `include_system_cas` or a mounted `ca_file`. This route in the Helm `values.yaml` follows the rules:

```yaml
gateway:
  config:
    routes:
      docs: http://docs-mcp.example.corp:8080
```